**I'm new to administering Claude Code. How can I find out whether a particular developer's session reports to our telemetry collector?**

Ask the developer to run `/status` inside Claude Code and read the **Telemetry** row, which shows whether that session sends to the OpenTelemetry collector set in the Enterprise Admin Console.

Some sessions never send to it. A `claude ssh` session sends nothing on any computer. On a computer with no managed settings, nothing comes from a session that uses a claude.ai login, an Anthropic API key, or a base URL of the developer's own. Computers whose managed settings name your organization follow different rules.

The row can read `configured to send to` while a collector that requires a token refuses the data, so also confirm arrival at the collector.